An internal automation portal lets employees choose a model from a dropdown before saving a new assistant. The developer wants the dropdown to offer only choices that will work.

The portal is built on Claude Managed Agents (beta), where an agent is a saved configuration with a required `model` field. The supported models, grouped by name, are:

- Fable: `claude-fable-5-2`, `claude-fable-5-1`, `claude-fable-5`
- Mythos: `claude-mythos-5-2`, `claude-mythos-5-1`, `claude-mythos-5`, `claude-mythos-preview`
- Opus: `claude-opus-5-6`, `claude-opus-5-5`, `claude-opus-5`, `claude-opus-4-8`, `claude-opus-4-7`, `claude-opus-4-6`, `claude-opus-4-5-20251101`
- Sonnet: `claude-sonnet-5-6`, `claude-sonnet-5-5`, `claude-sonnet-5`, `claude-sonnet-4-6`
- Haiku: `claude-haiku-5-5`, `claude-haiku-4-5-20251001`

Those twenty IDs fill the dropdown. Two of them carry a date suffix, `claude-opus-4-5-20251101` and `claude-haiku-4-5-20251001`, which the developer copies in full. The selected string is passed as `model` when the agent is created.